**Moving existing cloud templates to Pulumi with the Pulumi plugin for Claude**

The Pulumi plugin is listed in the Claude plugin marketplace as a way to build cloud infrastructure with Pulumi. According to its listing, it supplies skills for four kinds of work: writing infrastructure as code, troubleshooting deployments, managing secrets, and migrating from Terraform, CloudFormation, AWS CDK or Azure ARM.

The skills that it includes are `cloudformation-to-pulumi`, `package-usage`, `provider-upgrade`, `pulumi-arm-to-pulumi`, `pulumi-automation-api` and `pulumi-best-practices`. Two of these six are devoted to migration, one on the AWS side and one on the Azure side.

On the AWS side, `cloudformation-to-pulumi` takes AWS CloudFormation stacks or templates and converts, migrates or imports them into Pulumi programs. It is intended for a user who wants to leave CloudFormation for Pulumi, or who has a CFN template (CFN being short for CloudFormation) to convert.

On the Azure side, `pulumi-arm-to-pulumi` converts or migrates Azure ARM templates to Pulumi. ARM stands for Azure Resource Manager. The same skill accepts Bicep templates or code, so a team working in Bicep does not look for a separately named skill. Its scope also covers importing existing Azure resources.

Importing is part of both skills. The CloudFormation skill applies it to stacks or templates, and the ARM skill applies it to Azure resources that already exist.